**Highest pass rate wins the cutover, doesn't it?** *After tuning caching, `effort` and model choice on the Claude API, I was going to ship whichever configuration scored best.*

Score is only one axis. Plot every candidate configuration with its eval score against its cost per task, then take the Pareto frontier of that plot. The frontier is the set of configurations that no other candidate beats on one axis without losing on the other.

The cutover decision reads from that set. Your top scorer may be on it, but so may a configuration that scores slightly lower at much less cost, and ranking by pass rate alone hides it. Keep the cost axis per task, not per token, because Claude API spend is optimized per completed task.